Admins who want to point Claude Tag at Pylon's EU host can do so through the Pylon credential preset in Claude Tag access bundles, a change recorded in the Claude Code 2.1.277 changelog. An admin searching for the Claude Code setting once labeled "Web" will find it under a new name from that release, "Cloud sessions".